The 2026 State of AI Agents Report found that nearly 90% of the organizations surveyed used AI to assist with coding. The number comes from the survey of over 500 technical leaders that Anthropic ran with the research firm Material in late 2025. Anthropic called the result unsurprising, pointing to the growth of agentic coding over the previous 12 months.